**Q: We're moving our overnight `claude-fable-5-2` job to the Batches API. Can I copy the request parameters over unchanged, including the one that retries refusals on a second model?**

No, that one has to come out. The setting you mean is `fallbacks`, the Claude API's beta server-side refusal fallback, for example `fallbacks=[{"model": "claude-opus-4-8"}]`. On a regular `client.beta.messages.create(...)` call in the Python SDK, it makes the API re-run a declined request on the fallback model inside the same call. The Batches API rejects the parameter, so batch requests can't get server-side refusal fallbacks.

Remove `fallbacks` from each request before you submit the batch. Fallbacks are opt-in, and without them a refused request simply stops, which is reported as `stop_reason: "refusal"`.